**My understanding is that a recall in KoalaFix won't change any of our saved notes, though it isn't completely free of side effects. Have I got that right?**

Yes, on both counts. The `recall` tool in KoalaFix, the shared team memory connector for Claude and other AI assistants, answers the question of what your team already knows. It returns a verdict first, followed by the facts, notes and teammates' work. Saved facts and notes are not edited by a recall. It does leave traces, however: it logs what was read, it extends your own work leases (your holds on work in progress), and it can flag team searches that repeatedly go unanswered.